**Recorded pass rates for Claude 3.5 Sonnet and Claude 3 Haiku on Text to SQL**

The recorded Promptfoo evaluation in the Claude Cookbook guide "Text to SQL with Claude" (September 23, 2024) reported these pass rates on two older models:

| Prompt | Claude 3 Haiku | Claude 3.5 Sonnet |
|---|---|---|
| Basic | 83.3% | 88.9% |
| Few-shot | 77.8% | 94.4% |
| Chain-of-thought + few-shot | 88.9% | 100% |
| RAG + few-shot + chain-of-thought | 88.9% | 100% |

Few-shot prompts add examples, chain-of-thought asks for reasoning before the SQL, and RAG (Retrieval Augmented Generation) retrieves the relevant schema. Few-shot alone lowered Claude 3 Haiku's score. Current models need a fresh evaluation run.